# String, symbol, `JsonValue` or enum? A reference card for `type` values in the Claude API SDKs

In the SDK versions for Claude API version `2026-10-21`, a required field with one allowed value has no enum type. The value that you write instead depends on the language and the situation. Nearly all affected classes are beta Managed Agents types.

**Checking for an agent message event**

| SDK | Comparison |
| --- | --- |
| Ruby v2 | `event.type == :"agent.message"` |
| PHP | `$event->type === 'agent.message'` |
| Java v3 | `message._type().equals(JsonValue.from("agent.message"))` |
| Go v2 | `case "agent.message":` inside `switch event.Type` |

Ruby compares with a symbol, PHP and Go with a string, and Java with a `JsonValue`.

**Adding a resource to a session**

No value is needed. In PHP, `$client->beta->sessions->resources->add()` falls back to `'file'`, and if you do pass `type` it must be the string. PHP's `withType()` has the same string-only rule. In Ruby v2, `client.beta.sessions.resources.add` has a default for `type:`.

**Typed Ruby**

Sorbet sees the field as a `Symbol`, and RBS sees a literal such as `:text`. Three aliases are gone: `Type::OrSymbol` and `Type::TaggedSymbol` in Sorbet, and each class's `type_` in RBS. `.new(type: "text")` relied on `OrSymbol` allowing a `String`, so pass `:text` or skip the keyword.

**Still an enum**

An optional `type` is outside this change. Examples that keep their enum:

- Ruby: `Anthropic::Beta::BetaManagedAgentsGlobToolConfigParams`
- PHP: `Anthropic\Beta\Environments\BetaPackages`
- Java: `BetaManagedAgentsBashToolConfigParams`